Writing a wiki entry for a laundry-pickup app, a developer leaves room for two links: one for registering the company's AWS KMS key with Claude and one for assigning it to a workspace. The app uses Claude Platform on AWS, and the feature is customer-managed encryption keys (CMEK).

One link covers both. The Claude Console's Data retention page, `platform.claude.com/data-controls/retention`, hosts each step, and the dropdown menu at the top of the page sets the view.

To add a key, use the **Encryption keys** area; if it isn't visible, select **Organization** in that dropdown. To attach a key, select the workspace in the dropdown and choose the key under **Encryption key**, singular. The wiki entry should put a warning beside the second step, because attaching can't be undone.